**Design note: seeing AI coding work on developer machines**

*Context.* For Claude Enterprise, the Claude Compliance API returns session content from Claude Code used through the CLI and Claude Desktop. That content includes prompts, responses, tool calls content, and skills and artifacts content captured as transcript text. Three partner integrations relate to the endpoints and developers behind such work, and each answers a separate question.

*Who is building, and who is covered?* Clover Security gives security teams an organization-wide picture of Claude Code usage. It identifies the people building with Claude Code, measures how much of that usage Clover already protects, and shows where the gaps are. It then extends Clover's security controls to every developer.

*Are the organization's settings still safe?* Bluebear Security continuously compares a Claude Enterprise organization's security settings with a secure baseline. The settings it checks include SSO enforcement, trusted devices, permission bypass, network egress, data retention, and connector auto-approval. When a control drifts from the baseline, Bluebear opens an incident containing remediation steps. It also links Claude activity to what AI coding agents executed on developer machines.

*Which AI tooling exists across the organization?* Bloom Security is an endpoint security platform that offers visibility and governance over every AI tool, plugin, and MCP server in use. Its Compliance API integration deepens that view to every session, file, and configuration change for every user.

*Fit.* Clover suits a coverage question about Claude Code, Bluebear suits a configuration-drift question, and Bloom suits a question about the full set of AI tools, plugins, and MCP servers.